Say marketing wants a fresh logo on the morning of a campaign that should bring in new customers. If your app uses Linked billing (Claude Platform OAuth, beta) and is live, that swap would shut out everyone except test users from linking until Anthropic signs off, and a rejected change keeps them shut out. Renaming the app, moving its homepage, or editing redirect URIs has the same effect. The cause is Anthropic's change review, which is skipped only when your organization has invoiced billing.